**Changing or retiring a place where cloud sessions run**

When one of your own cloud environments needs changes or should be archived, open the environment selector in Claude Desktop's Code tab, move the pointer over that environment, and use the gear icon that appears. Creating another one starts from the same selector: bring up the **New environment** dialog, and should it ask where the environment runs, answer **Cloud**.